Before renaming a column, a database developer at an insurance broker pauses. Somewhere downstream, the finance team's weekly reports may depend on it, and she would rather know which ones before Monday morning than after.

Her question is about lineage, meaning how data assets feed into one another. The Monte Carlo MCP server, listed in the Claude marketplace under "Data & AI observability", names exploring lineage among its capabilities and includes two tools for it. One is getAssetLineage, for an asset's lineage. The other is getDownstreamBiReports, for the BI (business intelligence) reports that sit downstream. According to the listing, the server gives Claude direct access to the observability platform across the entire data stack. With Monte Carlo already in use at her company, she adds the plugin from claude.com/marketplace/plugins/monte-carlo.